**Permissions needed for the Zoom webinar endpoints**

An app that calls Zoom's webinar endpoints needs a permission, called a scope, that matches what it does, and the split falls between viewing and changing. The Zoom plugin for Claude, a partner-built plugin in the anthropics/knowledge-work-plugins repository, names two of them under "Required Scopes" in its REST API webinars reference. Creating, updating or deleting a webinar falls under `webinar:write`, while viewing webinars falls under `webinar:read`.